**Q: We'd be running Claude for Manufacturing off scheduled exports. I assume every skill works equally well that way?**

Not equally. On the access ladder in the `custom-connector` skill of Anthropic's Claude for Manufacturing plugin, scheduled exports are Tier 7, and the stated repercussion is that freshness is capped by the export cadence. Everything the plugin reports is as of the last drop, meaning the most recent exported file. That is fine for the `daily-production-report` and `quote-build` skills. It is not fine for a live breakdown diagnosis. For that reason, the `custom-connector` skill tells Claude to say which skills degrade at Tier 7 and by how much.